# Briefing for MCP Proposal Authors: Does SEP-2596 Apply to Your Change?

**What problem was the policy written for?**
SEP-2596 (created 2026-04-17) supplied the mechanics for a defined deprecation cycle, which the Model Context Protocol (MCP) Core Maintainers agreed on April 1, 2026 that the protocol needed. Two proposals open at the time had no retirement process to use: #1540, on consolidating `Resource` and `ResourceTemplate`, and SEP-2577, on deprecating roots, sampling, and logging. Implementers also could not say whether "soft-deprecated" differed from "deprecated", or how long either lasted.

**Was there a precedent for abrupt removal?**
JSON-RPC batching was one. It arrived in revision `2025-03-26` and was gone in `2025-06-18`, a single release later, without any deprecation period.

**Which changes fall under the policy?**
It governs features of the MCP core specification, namely protocol messages, capabilities, transports, schema types, and normative behavioral requirements.

**Which changes fall outside it?**
Three things are excluded: the independent lifecycle of SDK-specific APIs, registry policies, and the Draft, Current and Final lifecycle of the specification document, which the versioning guide defines.

**If my feature is removed, must SDKs delete it?**
The policy does not require that of releases still supporting an earlier revision where the feature was Active or Deprecated. Each SDK's revision-support policy decides when it goes.

**Can a deprecation be undone?**
A feature in the Deprecated state MAY return to Active. Write a SEP that supersedes the deprecation SEP and documents the changed circumstances, and take it through the same approval path as a deprecation. Should the feature be deprecated again, the minimum deprecation window before removal restarts from the revision in which that new deprecation takes effect.